A team that wants each new retro to follow its established format, and to be stored beside earlier ones, can arrange that by putting a few files in one place. Claude Cowork picks up the format from the retro template, last sprint's retro and the running list of action items when they sit together. It then saves both the retro and the on-call handoff to that same location. This location is the working folder, which the user sets before giving Claude the prompt.